**After the resume loop exits**

A loop that resumes a Claude turn while an `available` token comes back will exit once that token is missing, and the exit alone doesn't say why. In Resumable Messages (Claude API, beta), the turn may have ended, as a value like `end_turn` shows. It may have stopped with `model_context_window_exceeded`. Or it may have stopped at `max_tokens`, `server_timeout` or `pause_turn` with another type, `unavailable` for instance, in `stop_details.resumption`. Reading `stop_reason` separates these cases.